A graduate student in economics is cataloguing which investing add-ons for AI assistants go beyond stocks and bonds, and she wants to know whether any of them has tools dealing with events. The Public Holdings connector, found in the Claude marketplace, belongs in her notes. It links a user's Public investment portfolio to Claude, and five of its 24 tools carry the word "event" in their names:

```
get_current_event
get_event_categories
get_event_contract_bars
get_event_details
get_event_summary
```

Four of the five share the prefix `get_event_`, while `get_current_event` puts the word at the end. One name, `get_event_contract_bars`, refers to event contracts specifically. In her table she records these five as the event group of Public Holdings.